The Evernote plugin in the Claude marketplace lists six search tools for its MCP server, which connects an Evernote account to AI tools:

```
search_notes
search_notebooks
search_spaces
search_tags
search_tasks
semantic_search
```

Five of the names point to the kind of item searched: notes, notebooks, Spaces, tags and tasks. The sixth refers to semantic search, which the listing describes as surfacing notes by what they are about.